# Incident Review: A Tutoring App That Stopped Mid-Answer (Claude API, Python SDK)

**What happened.** A tutoring app streamed answers from `claude-opus-5-6` through the Anthropic Python SDK. One evening several answers ended mid-sentence with an unhandled exception. The only handler around the stream was `except anthropic.RateLimitError`, and it never ran.

**Cause.** The Claude API had become overloaded after those streams opened. HTTP 200 is sent when a stream begins, so a later failure can't use an error status. The API instead writes an *error event*, an error message inside the stream, and the SDK does not retry the request.

The Python SDK raises every error event as `anthropic.APIStatusError`, with the stream's 200 as its status or no status at all. A branch tied to one status (`RateLimitError`) or to one error code's class (`EnforcedSpendLimitReachedError`) doesn't match it. The distinguishing value is `e.type`, which holds one of the error types documented for HTTP errors.

**Fix.** The `with` block and its loop now sit inside `try`. The code needs the latest SDK version.

```python
import anthropic

client = anthropic.Anthropic()

try:
    with client.messages.stream(
        model="claude-opus-5-6",
        max_tokens=1024,
        messages=[{"role": "user", "content": "Explain long division."}],
    ) as stream:
        for text in stream.text_stream:
            print(text, end="", flush=True)
except anthropic.APIStatusError as e:
    if e.type == "overloaded_error":
        print("\nThe tutor is busy:", e.api_message)
    else:
        raise
```

The `else` branch re-raises, so error types other than an overload stay visible.

**Open item.** A connection that drops partway through a stream is a separate failure. No error event is delivered in that case, and an `anthropic.APIConnectionError` branch might not catch the resulting error. The team will look up the type that does in the SDK error types reference before adding a branch for it.